Ingrid handles vendor invoices for an insurance software company whose developers run Claude Code through AWS Bedrock. She searches the AWS statement for the cost of automated pull request reviews and finds nothing. A team lead also worries that the reviews are eating into the plan's allowance.

The charges are for Code Review for Claude Code, which is available on Team and Enterprise plans (not for organizations with zero data retention enabled). Its costs appear on the organization's Anthropic bill, regardless of whether the organization uses AWS Bedrock or Google Vertex AI for other Claude Code features. Ingrid should therefore look at the Anthropic bill.

The team lead's concern doesn't apply either. Code Review usage is billed separately through usage credits and doesn't count against the plan's included usage.